Players of a text adventure built on Claude can switch to "hard mode" in the middle of a quest. The C# developer's first attempt pastes the new rules into the player's own message, so operator instructions and player dialogue end up mixed together.

The Claude API accepts a mid-conversation system message: an instruction with its own entry in the message list. In the Anthropic C# SDK, that entry is a `SystemMessageParam` added to `Messages`. It goes right after a user message, and it is either the last entry in the list or is followed by an assistant turn. The top-level `System` parameter stays exactly as it was.

```csharp
messages.Add(new UserMessageParam { Content = "I open the cellar door." });
messages.Add(new SystemMessageParam { Content = "Hard mode is on. Give no more hints." });
```

The next `client.Messages.Create` call sends this list together with the original `System` text.